A client that adds a credential to a Claude Tag Bundle has two kinds of failure to handle. One kind is the set of general HTTP errors that any Claude API method can return. The other is the set of errors specific to the beta endpoint `POST /v1/organizations/claude_tag/bundles/{bundle_id}/credentials`, which come with status 400, 403 or 409. Several of those share a status, so the client tells them apart by reading a code from the response body, found at `error.details.error_code`.